A defect investigation can lead back to something the plant bought. When the top-ranked candidate cause implicates purchased material, Claude for Manufacturing has a way to start a sourcing action from that finding: a flag is raised for what the skill calls Chain 5. The marker is called the supplier-caused flag, and the skill responsible for raising it is root-cause-capa.